`expected_content_sha256` is an optional query parameter of the Claude API's beta Delete a Memory endpoint, `DELETE /v1/memory_stores/{memory_store_id}/memories/{memory_id}`. Its value is a hash written as 64 lowercase hexadecimal characters. With it set, the memory is deleted only if the memory's current `content_sha256` equals the supplied value. A mismatch makes the request fail with HTTP status 409, and nothing is deleted.